If spiffe-helper fetches JWT-SVID identity tokens for the audience `https://api.anthropic.com`, Anthropic's configuration has to name that same audience along with the workload's SPIFFE ID, the token's `sub` claim. It also names the issuer, target service account, workspace, OAuth scope and access token lifetime. In Workload Identity Federation for the Claude API, the resource holding all of this is the federation rule:

```json
{
  "name": "spire-inference-worker",
  "issuer_id": "fdis_...",
  "match": {
    "subject_prefix": "spiffe://prod.example.com/ns/inference/sa/worker",
    "audience": "https://api.anthropic.com"
  },
  "target": {
    "type": "service_account",
    "service_account_id": "svac_..."
  },
  "workspace_id": "wrkspc_...",
  "oauth_scope": "workspace:developer",
  "token_lifetime_seconds": 600
}
```